Deepak, a Windows systems administrator, asks Claude Code to mirror a folder of installers to a backup drive. The files arrive, yet the `robocopy` step shows an error with exit code 1, and he starts hunting for what broke.

Nothing broke. In Claude Code's PowerShell tool on Windows (a preview feature that runs PowerShell commands natively), several errors appear even though the command didn't fail:

* `robocopy` uses exit codes 1 through 7 to report a result, such as files copied. A copy that really failed exits with 8 or higher.
* `where.exe` shows `Error: Exit code 1` when it finds no match.
* `fc.exe` and `diff.exe` show `Error: Exit code 1` when the compared files differ.

For his backup job, Deepak should check whether the `robocopy` code is 8 or above before treating the copy as failed.